**External identities in the compliance activity feed**

When a trusted provider vouches for a caller that has no Anthropic-provisioned account or service account, the Claude Compliance API labels the actor `federated_actor`. The vouching party is a cloud-provider gateway or a federation issuer that the customer registered, and the `provider` object's type is `aws`, `azure`, `gcp` or `oidc`. An outside workload that presented a verified OIDC token is labeled `federated_identity_actor` instead, and that record keeps the JWT's verified `issuer` and `subject` along with an optional `audience` array.

```json
{ "type": "federated_actor", "provider": { "type": "aws", "account_id": "...", "signed_principal": "..." } }
```